`"enabled": False` in `default_config` switches off the whole `agent_toolset_20260401` toolset for one agent in Claude Managed Agents (beta). Entries in `configs` then switch individual tools back on by name. A reviewer subagent stays read-only by re-enabling `read`, `glob` and `grep` and nothing else, with `permission_policy` set to `{"type": "auto"}` next to the disabled default. This is the `tools` argument for the Python SDK's `client.beta.agents.create`:

```python
tools=[{"type": "agent_toolset_20260401",
        "default_config": {"enabled": False, "permission_policy": {"type": "auto"}},
        "configs": [{"name": n, "enabled": True} for n in ("read", "glob", "grep")]}]
```